A vault credential, the stored third-party secret that a Claude Managed Agents (beta) session references by vault ID, goes unchecked at the moment it is registered. The platform keeps the value exactly as supplied, and validation waits until session runtime. If the value proves invalid then, the failure appears as an authentication error or a downstream error. That error is emitted, but it does not block anything: the session carries on running after it.